**Exit codes `7`, `8`, `9` and `13` of the MCP Inspector CLI**

These four codes come from `--verify`, the MCP Inspector CLI's check of the skills an MCP server offers.

- `7`: a skill violates SEP-2640 through a conformance, digest or size mismatch.
- `8`: the CLI couldn't check every skill within its read bounds.
- `9`: with `--verify --require-digests`, a skill advertises no digests.
- `13` (`skills_empty`): `skills/list --verify` had nothing to verify because the server returned an empty catalog. It is non-zero since "verified" over no skills would be a false pass.